Guessing at field names has cost the developer of a school-bus routing assistant a morning. She wants a breakdown of where her Claude API tokens go, and her script for pulling spend data rests on parameters she assumed would exist.

That breakdown is the token profile, the Step 1 output of the cost-optimization workflow. The usage and cost report facts behind it come from the Usage and Cost Analytics API docs, a separate reference from the platform guide and cookbook that hold Anthropic's measured savings results. For the complete parameter and response schemas, she follows the links from those docs to the API reference pages and writes her script against what they list.

These docs are fetched when the schemas are needed, as they are here. The pages required before sizing any savings are different: "Optimizing for cost and intelligence" and Pricing.